**What Send to does after the user confirms**

**Send to**, in the **Export** options of a design in Claude Desktop on third-party (3P) 20.10192.0 or later, works through Claude and a connector. Once the user selects an app and confirms, Claude Desktop hands Claude the design as a file, either in the chat or task beside the design or in a new task. Claude reads that file and makes a copy in the other app with the connector's tools. As a result, the design's content reaches the organization's inference provider and, through the connector, the other app. Each connector call is subject to the organization's tool permissions for that connector.